**A model swap that ends in a 400**

A developer in a workspace without data retention changes a working Claude API request to use Claude Fable 5.1. That model is a Covered Model: it requires 30-day retention unless the organization qualifies for zero data retention with it. If the organization doesn't qualify, the configuration misses the requirement and the call is rejected with a 400 of type `invalid_request_error`. The message reads "In order to access this model, your organization or workspace must have data retention enabled." A Claude Mythos 5, 5.1 or 5.2 request would have produced a 404 `not_found_error` instead.